A technical writer named Priya keeps a prompt with two blanks that get filled in later: one for reference material and one for a reader's question. She wants made-up inputs to try it on, but she isn't sure how to tell a script where the blanks are.

The Claude Cookbook recipe "Generate synthetic test data for your prompt template" handles this in Python. She pastes her prompt in as a string and wraps each placeholder, called a variable, in double curly brackets. The helper `extract_variables` then finds the names:

```python
import re

def extract_variables(prompt_template):
    pattern = r"{{([^}]+)}}"
    variables = re.findall(pattern, prompt_template)
    return set(variables)

prompt_template = "Use {{DOCUMENTS}} to answer {{QUESTION}}"
variables = extract_variables(prompt_template)
```

Here `variables` holds `DOCUMENTS` and `QUESTION`. Those names are what the recipe later asks Claude, through the Claude API, to fill with realistic values.